**Q: `ant apply` on my edited Daily brief quickstart plans 3 resources where I expected 5, and on another machine it can't work out what `vault.yaml` is. Ideas?**

A plan of 3 resources instead of 5 points to how the memory stores are written in `deployment.md`. In the Daily brief quickstart for Claude Managed Agents, they must be `path` entries of this form:

```yaml
- path: ./memory_store_x.yaml
```

Writing them as `memory_store_id: ./...` is what produces the short plan.

When `ant apply` says it cannot tell what kind of resource `vault.yaml` is, there are two possible causes. Either the file lost its `type: vault` line, or the installed `ant` CLI is older than 2.0, the minimum version the quickstart needs.